`model_context_window_exceeded` joins `refusal` as a stop reason that Messages API code has to handle when it migrates from Claude Haiku 3.5 or earlier to Claude Haiku 5.5. A stop reason is the response value that says why the model stopped. Two more tasks belong to the same migration path. Code that matches tool call string parameters exactly should allow for trailing newlines, and prompts should be reviewed.

```text
refusal
model_context_window_exceeded
```